Four fixed values and six app-supplied values make up a Claude Platform OAuth (beta) authorization request. The fixed ones are:

```
response_type=code
code_challenge_method=S256
connection_type=organization_shared
connection_auth_target=platform
```

The app fills in `client_id`, `redirect_uri`, `scope`, `state`, `code_challenge` and `user_profile_id`. It adds its client authentication parameters, such as `client_assertion_type` and `client_assertion`, to the same body. The destination for all of it is `https://auth.claude.com/v1/oauth/par`, known as the pushed authorization request (PAR) endpoint.